**My understanding is that a denied tool call halts the subagent and pings my client so I can override it. Is that how `auto` works in Claude Managed Agents?**

No on both counts. When the server denies a subagent's call under the `auto` permission policy, the subagent keeps running, and nothing is cross-posted to the primary thread (the session-level event stream). The event and the error tool result appear only on the subagent's own thread stream at `/v1/sessions/{session_id}/threads/{thread_id}/stream`. Your client is asked under `auto` only when the server reaches no determination. A thread's stream doesn't replay earlier events, so list the thread's history to review what already happened. In Python, with `thread` as the subagent's thread:

```python
for event in client.beta.sessions.threads.events.list(
    thread.id,
    session_id=session.id,
):
    print(f"[{event.type}] {event.processed_at}")
```

Session threads are in beta (header `managed-agents-2026-04-01`).